`predefined_agents` appears twice in the `multiagent_20261001` block of Claude Managed Agents (beta), and the two lists are separate. Under `subagents` it is the roster, the existing agents to which the agent delegates tasks. Under `workflows` it holds the existing agents that a workflow run (a background program running many agents in phases) may use. Both lists accept the same entry forms and stop at 20 entries each. The type is not accepted on Amazon Bedrock. In Python, with the entries elided:

```python
multiagent={
    "type": "multiagent_20261001",
    "subagents": {"type": "enabled", "predefined_agents": [...]},
    "workflows": {"type": "enabled", "predefined_agents": [...]},
}
```